A client that wants forty research sources checked in parallel by a Claude Managed Agents (beta) agent with dynamic workflows enabled sends a description of the job, with no launch request to any endpoint. From there the agent writes the workflow and chooses whether a run is warranted. Its choice is guided by the system prompt, which should name checking many sources as a task for a run. The client can also state the wish outright, for example "Check these forty sources in a workflow run." Both the description and that request travel in a `user.message`.